A service account key pointed to by `GOOGLE_APPLICATION_CREDENTIALS` is enough to authenticate the `ant` CLI with Claude Models on Google Cloud (Anthropic managed), since any credential discovered by Google's Application Default Credentials is used. The project attached to those credentials serves as the default project, and `global` serves as the default location. To set these values on the command line, pass `--google-cloud-project` and `--google-cloud-location`, and name the workspace with `--google-cloud-workspace-id`.